Halfway through a Claude Code session, a physics graduate student named Noor remembered the plotting instructions she had enabled on claude.ai. She typed `/login`, signed in with her claude.ai account, opened `/skills`, and found none of her account's skills. She waited a few minutes and looked again, with the same result.

Waiting won't help, because a user who signs in with `/login` during a session has to restart Claude Code to start syncing. Skill sync in the terminal (Claude Code v2.1.273 or later) downloads the skills enabled for a claude.ai account in the background when a session starts. Noor quits Claude Code, launches it again while signed in, and runs `/skills`, where downloaded skills are listed under `claude.ai sync`.